While reviewing a pull request for a planetarium's show-scripting agent, a developer sees `claude-fable-5-2` in the configuration. The project's validation list knows only Opus, Sonnet, and Haiku names, so the check rejects it, and she wonders whether the ID is a typo.

It is a valid choice. Claude Managed Agents (beta, header `managed-agents-2026-04-01`) supports seven models from the Fable and Mythos families:

| Family | Model IDs |
| --- | --- |
| Fable | `claude-fable-5-2`, `claude-fable-5-1`, `claude-fable-5` |
| Mythos | `claude-mythos-5-2`, `claude-mythos-5-1`, `claude-mythos-5`, `claude-mythos-preview` |

The 5, 5-1, and 5-2 versions appear in both families, while `claude-mythos-preview` is the only preview ID among them. The fix belongs in the planetarium's validation list: add these seven IDs next to the supported Opus, Sonnet, and Haiku models.